Does your load balancer target pods or the Service? For self-hosted Claude Managed Agents on Kubernetes, the answer decides who keeps traffic away from servers that aren't ready. With the `cma-server` Service as the target, the job is already done. With pods as targets, the load balancer takes it over by checking each pod individually and skipping those that respond with status `503`. The path to probe on each pod is `/cma-server/readyz`.